An operations director at a biotech company is reviewing tool requests from several departments. One request asks for a Claude connector by Insira, and she needs to decide which teams it suits and what benefit is claimed for it.

The connector is Cortellis Regulatory Intelligence, and its Claude marketplace listing names the audience plainly: it is designed for life sciences and regulatory teams. The listing says that the connector delivers "fast, transparent, and compliant insights", and it names three ways in which these help users: accelerating research, reducing manual effort, and making better-informed decisions.

Those benefits are the listing's claims, and she can record them that way in her review. They rest on what the connector does, which is to connect Claude to Insira's global regulatory content and answer natural language questions with references.